A game studio programmer has a class that saves sound to disk and a Windows video session that produces sound, but nothing connects them, and she is unsure who should own the recorder.

The Zoom plugin's "Raw Audio Capture" example, in Anthropic's knowledge-work-plugins repository, shows the wiring for the Zoom Video SDK. Its header includes `zoom_video_sdk_delegate_interface.h` and uses the `USING_ZOOM_VIDEO_SDK_NAMESPACE` macro. A delegate class derives from `IZoomVideoSDKDelegate`, creates the `AudioCapture` recorder in its constructor, deletes it in its destructor, and forwards mixed audio to `OnMixedAudio` and one-way (per-user) audio to `OnUserAudio`:

```cpp
class MyDelegate : public IZoomVideoSDKDelegate {
private:
    AudioCapture* m_audioCapture;
public:
    MyDelegate() {
        m_audioCapture = new AudioCapture("audio.pcm");
    }
    ~MyDelegate() {
        delete m_audioCapture;
    }
    void onMixedAudioRawDataReceived(AudioRawData* data) override {
        m_audioCapture->OnMixedAudio(data);
    }
    void onOneWayAudioRawDataReceived(AudioRawData* data,
                                       IZoomVideoSDKUser* user) override {
        m_audioCapture->OnUserAudio(data, user);
    }
    // ... other callbacks
};
```